While prototyping a podcast transcript tagger, a developer calls Claude Platform on AWS with cURL and keeps getting a vague message that the signature was rejected. Nothing in it says what is wrong.

A likely place to look is the `--aws-sigv4` option, which tells cURL how to apply SigV4, AWS's request-signing method. Its value follows the format `aws:amz:<region>:<service>`. The service name for Claude Platform on AWS is `aws-external-anthropic`, and the region has to equal the one in the endpoint URL. For the hostname `aws-external-anthropic.us-west-2.api.aws`, the option reads:

```text
--aws-sigv4 aws:amz:us-west-2:aws-external-anthropic
```

Getting either part wrong produces the same generic signature-rejection error with no specific diagnostic. The developer should compare both the region and the service name character by character, especially after copying the command from a script written for another region.